**For Claude Platform on AWS, should I generate keys and manage teammates in the Claude Console like I do on the regular Claude API?**

Both tasks move to AWS. A request to Claude Platform on AWS authenticates in one of two ways: with AWS credentials (SigV4 request signing) or with an API key. The key is generated in the AWS Console, where the service page has an **API keys** entry in its sidebar, and not in the Claude Console.

Membership follows the same pattern. You control who belongs to the organization in AWS IAM, not in the Claude Console. The Claude Console still handles other jobs, such as setting spend limits and requesting higher rate limits.